**I put my validation logic in `canUseTool`, assuming it sees every tool call. Some calls run without ever hitting it. Why?**

The `canUseTool` callback in the Claude Agent SDK isn't a checkpoint for all calls. It handles the ones that still need approval. A call approved by an allow rule, by `acceptEdits` mode, or by `bypassPermissions` mode silently skips whatever permission checks your callback contains.

For example, an `Edit` call that an `allowedTools` entry approves never reaches your validation code. To inspect such calls, move the checks into a `PreToolUse` hook. That hook also runs for calls approved in those three ways.